Two materials companies plan to develop a coating together, each contributing know-how and each getting rights in the result. The lawyer for one of them cannot say whether her client is the giver or the taker of IP, because it is both. The ip-clause-review skill, in the ip-legal plugin of Anthropic's anthropics/claude-for-legal repository, anticipates this ambiguity. It names two examples: a collaboration agreement where both parties contribute and both receive rights, and a reseller agreement with flow-through IP. When the side is ambiguous, the skill tells Claude to ask:

> Which side is [company] on for this agreement's IP? Granting rights, receiving rights, or both? If both, I'll review each direction separately.

She would answer both, and the rights her client grants and the rights it receives would then be reviewed separately. The question belongs to Step 1 (Orient) of the workflow.